**Q: What does Evinova expect clinical trials to look like in 2030, and where does Anthropic fit?**

Evinova's forecast, quoted on Anthropic's Claude for Life Science Teams page, is that "the clinical trial of 2030 will be designed by AI, managed by intelligent agents, and continuously optimized in ways that are simply beyond human bandwidth at scale." Evinova added that it is building that future now instead of waiting for it. On the partnership with Anthropic, Evinova said it works because the two companies are aligned on one principle: AI in clinical development must be safe, explainable and accountable. It described the pairing as safety-first frontier AI capability joined with deep industry transformation experience.